**Q: I ran `claude --model data-claude-opus-4-8` and got "is not in your role's availableModels allowlist", but the error mentions a different model than the one I typed. I'm in both team groups. What's going on?**

That is what happens on Claude apps gateway when you belong to both `team-platform` and `team-data` but have no pair group. The gateway uses the first matching policy by default, so you got the `team-platform` policy, which doesn't allow the data team's id. The message `is not in your role's availableModels allowlist` names Claude Code's default model, not the id you passed, so the mismatch is expected. Ask your administrator to add you to a pair group such as `team-platform-and-data` whose policy allows both ids and is listed first, then run `/login` again.